**Authorization for cloud-hosted agents using MCP**

Standardized auth is what makes the Model Context Protocol (MCP) practical for agents hosted in the cloud, Anthropic wrote on April 22, 2026. Three mechanisms address three separate moments in a credential's life.

The first moment is registration and initial sign-in. For servers that require OAuth, the latest MCP spec supports Client ID Metadata Documents, or CIMD, for client registration. This is Anthropic's recommended approach: users get a fast first-time flow and meet far fewer surprise prompts to re-authorize. Support existed in the MCP SDKs, Claude.ai and Claude Code.

The second is reuse at runtime. After a user has authorized, a cloud-hosted agent has to hold the tokens and use them again. Vaults in Claude Managed Agents cover this. A developer registers a user's OAuth tokens once and references the vault by ID when creating a session. The platform then injects the right credentials into each MCP connection and refreshes them, so there is no secret store to build and no token to pass with each call.

The third arises in the middle of a task. Elicitation is the MCP feature that lets a server pause a tool call to ask the user for input. Its URL mode sends the user to a browser to complete downstream OAuth, make a payment, or supply any credential that should never transit the MCP client; as of April 22, 2026, Claude Code supported it and more clients were in progress. Form mode, supported broadly, has the client render a native form from a simple schema, which suits a missing parameter, a confirmation before a destructive action, or a choice between ambiguous options.